**An inherited tunnel whose page looks different**

An administrator at an architecture firm takes over the connection between Claude and the firm's project-tracking MCP server. He wants to deploy an edited setting, but the tunnel's page in claude.ai lacks a section that a colleague told him to expect.

He should find out whether this is a research preview MCP tunnel before changing anything. Any one of these signs on the tunnel's page in claude.ai identifies one:

* The page shows a **Beta** badge.
* The page shows **Beta token**.
* The page has no **Connect tokens** section.

A research preview tunnel has its own guidance, called "Upgrading from research preview", and he reads that first. It comes ahead of the general Claude Enterprise procedure for applying a change, which deploys edited values or config files to a running tunnel.